Nadia is finishing a teammate's Python service for a bicycle repair chain. The teammate already stored a gear diagram with the Files API by calling `client.files.upload`, which returned an object named `uploaded`. Nadia needs mechanics' questions to refer to that stored diagram, and the image bytes aren't part of her code at all.

She doesn't need them. The upload returned a file ID, a short string naming the stored image, and the Claude API accepts that ID in place of the image. The block's outer `type` stays `"image"`, while the `type` inside `source` becomes `"file"` and the ID goes in `file_id`:

```python
content = [
    {
        "type": "image",
        "source": {"type": "file", "file_id": uploaded.id},
    },
    {"type": "text", "text": "Which part connects to the chain?"},
]
```

Each new question reuses the same ID with different text.